Joining a Claude Team or Enterprise organization need not end a personal Free, Pro, Max or Ultra account that uses the same email address. A person who wants the personal account to stay active keeps both accounts and moves between them from the account menu. A person who no longer wants it can give it up: they pick "Start fresh" (nothing moves) or "Bring what you can," and then the personal account is closed and deleted under Anthropic's data retention practices. That second path is "Use your organization only."